**Q: For a multi-turn chat on Claude Managed Agents with async tools, is there any bookkeeping to do in Python before I send the next user message?**

Yes, if your loop reads the session history on each connection. That history can contain `session.status_idle` events from earlier turns, and a handler that treats an idle as the end of the turn would stop on an old one. Before sending the new `user.message`, list the existing idle events with the `types` filter and add their IDs to `seen`, the set of event IDs that your handler skips. An earlier turn's idle then can't end the new turn.

```python
for event in client.beta.sessions.events.list(session.id, types=["session.status_idle"]):
    seen.add(event.id)
message = {"type": "user.message", "content": [{"type": "text", "text": text}]}
client.beta.sessions.events.send(session.id, events=[message])
```